**Q: I already described my company while setting up another claude-for-legal plugin. I gather product-legal won't make me repeat all that?**

That's right, provided the shared profile exists. The claude-for-legal plugins share a company profile at `~/.claude/plugins/config/claude-for-legal/company-profile.md`. The `product-legal` cold-start interview tells Claude to read that file, show a one-line confirmation and, once you confirm, skip the company questions and go to the plugin-specific ones. Saying "update" lets you change the shared profile.

When the file is missing, Claude is told to ask the company questions and write the answers to the shared profile, following `references/company-profile-template.md` in the plugin root, so the other legal plugins can skip them.